# Design sketch: a terminal-only repository assistant, March 2025

An imagined developer wanted Claude to run shell commands and edit files in a code repository through the Messages API, with no desktop control. The choices below reflect the Claude API releases of late February 2025.

**Tools included.** The sketch used `bash_20250124` for commands and `text_editor_20250124` for edits. Both were released on February 24, 2025 with the same functionality as their previous versions. Their novelty was independence, since the release decoupled them from the computer use system prompt. Neither required a beta header.

**Tool left out.** The third version from that day, `computer_20250124`, was the computer use tool and the only one of the three that needed a beta header, `computer-use-2025-01-24`. A terminal-only assistant had no use for it.

**Closing report.** After the edits, the assistant had to write a plain summary and take no further action. The final request set `tool_choice` to the `none` option, added on February 27, 2025, which prevented Claude from calling any tools. The same update meant that a request holding earlier `tool_use` and `tool_result` blocks no longer had to provide `tools`.

**Noted for later.** The February 24 release contained two more relevant items. Token-efficient tool use improved overall performance when using tools with Claude. Vision support came to Claude Haiku 3.5, which let that model analyze images, so the developer listed it as a candidate for reading screenshots attached to bug reports.